To give Claude a preference that holds in all conversations, a user opens Settings > Your Claude (Settings > Account in the older Settings layout) and edits Instructions for Claude. To group the files, instructions, and context for related work, the user sets up a Project, usable in any conversation. What Claude remembers from earlier chats also feeds into the tasks it carries out, through memory. These three features help users pick up where they left off in the new Claude experience, where chat and Claude Cowork are combined.